**We already have a zero-retention agreement with Anthropic, so I take it that carries over to our Binder Gauntlet sessions under the program grant?**

It does not carry over. The Binder Gauntlet guide in Anthropic's anthropics/life-sciences repository describes the published terms of the program it runs in, and under them zero data retention is not available. Existing zero-retention or custom-retention agreements do not apply to usage under a grant. Processing takes place on Anthropic's first-party service, and Anthropic retains program usage for 30 days on every program surface. The guide also states that Anthropic never uses program usage for model training or product improvement.